# Preflight: five questions before an EFS attach request

Attaching a bucket to a workspace through the Admin API tells Anthropic to store that workspace's Sealed Safety Data there. The feature is customer-owned storage in Enterprise Frontier Safeguards (EFS), which is in beta. The request is `POST /v1/organizations/workspaces/{workspace_id}`, and each question below matches a value that it can return in `error.details.error_code`.

1. **Is the bucket activated, and is the ID yours?** An unactivated bucket, or an `external_storage_id` that doesn't name External Storage (Anthropic's record of a bucket) in your organization, produces `storage_not_attachable`. After you activate the bucket or fix the ID, resend. If the `message` cites something else, contact your Anthropic account team.
2. **Do the user profiles agree?** Bucket and workspace need the same user profile, or neither may have one. A difference yields `storage_profile_mismatch`, with instructions in the `message`.
3. **Has Anthropic approved turning off Anthropic Human Review?** EFS needs that review off. Without the approval, both attach and Create Workspace requests can return `approval_required`.
4. **Does your own policy allow the change?** `workspace_policy_violation` means that your organization's policy refused the attach, for instance because it requires Anthropic Human Review.
5. **Does the organization have a Business Associate Agreement (BAA)?** If it does, an attach or Create Workspace request can return `baa_confirmation_required`. Turn on EFS in the Claude Console and select the checkbox about protected health information.

A wrong answer is usually recoverable. An attach that fails with any of these five codes, or with `human_review_on_with_external_storage` or `transcripts_storage_required`, changes nothing unless the `message` lists changes that were saved. Success is harder to undo: the first attach that succeeds ties the bucket, its name, its KMS key and its IAM roles to the organization. Treat that tie as permanent, and confirm first that your key or token belongs to the right organization.